**Doesn't the cookbook's vulnerability agent compile the code and prove each crash? I figured it ran a sanitizer build.**

It doesn't. The Claude Cookbook vulnerability detection notebook, written with the Python Claude Agent SDK, stays read-only. Its find agent gets these settings and works by reading and reasoning about the code:

```python
allowed_tools=["Read", "Grep", "Glob"],
disallowed_tools=["Bash"],
```

Crash confirmation is what a production version would add. It would put `"Bash"` in `allowed_tools` so the agent can compile the target with `-fsanitize=address` and confirm each crash. That setup belongs inside a locked-down container, which is the reason the notebook leaves it out. Any real target also requires authorization to assess the code.